**Q: Is going async an all-or-nothing setting per tool, or can my code decide at runtime? I'm designing an agent on the Claude Messages API.**

**A:** Your code decides for each call. Nothing in a tool's definition marks it as async. A call becomes async when its first `tool_result` has `status: "running"`. Three example patterns:

- Answer every call of a slow tool with a running result.
- Send a running result only if the tool hasn't finished after a few seconds.
- Let Claude choose through a tool input that you define yourself, such as `run_in_background`. It's your own input, so your code reads it and acts on it.

Each pattern needs the wait tool, `wait_20261101`, in `tools`, added on the conversation's first request. Async tools need no beta header of their own.